**`SSE stream ended by server` and `SSE reconnected after`**

`SSE stream ended by server` is normal when it appears once in a Claude Code self-hosted runner's log. If it appears again and again, check the proxy's time limit for long-lived responses, because a session's messages arrive over a streaming response that stays open. `SSE reconnected after` doesn't mean anything reached the session, so look for one of the other SSE lines after it. Both apply to runners on v2.1.287 or later at the default `--log-level info`. Self-hosted environments are in public beta on Team and Enterprise plans.